Marta runs an MCP server that starts deployment pipelines for several teams. One morning a colleague asks who kicked off last night's job and whether anyone collected its output, and her logs show only raw HTTP lines.

The Model Context Protocol proposal SEP-1686 (Tasks), created 2025-10-20, addresses this gap for receivers, the side that accepts a task-augmented request and runs it. Receivers SHOULD log task creation, completion and retrieval events for audit purposes, and SHOULD include session or auth context in those logs when it is available. Marta therefore writes a log line when a task is created, when it completes and when its result is retrieved, each with the caller's session or auth context if she has one.

SEP-1686 is a historical record of the experimental tasks feature in the `2025-11-25` specification; the current specification holds the authoritative requirements.